On a whiteboard in the accounting department, a lecturer named Priya has listed every change she has noticed since her students began using AI. The list is long, and she cannot tell which items to resist and which to welcome.

The Claude Academy lesson "AI's impact and your discipline", from the course on teaching AI Fluency, suits this sorting task. Its video provides frameworks for analyzing AI's impacts on a field. It teaches that some disruptions are opportunities to leverage while others are problems to solve, and that the educator's own expertise determines which is which.

In practice, Priya watches the video and then goes down her whiteboard item by item. Drawing on what she knows about accounting and about teaching it, she marks each change as an opportunity or a problem.